Priya, a front-end developer at a travel startup, has noticed that the spacing values in the brand PDF no longer match the ones in production. Her team's real values live in a design-tokens package in a repository, and she wants Claude's brand rules to follow the code that customers actually see.

Her colleague is building a brand skill called /on-brand in Claude Cowork, a reusable command that enforces the company's brand rules. Priya should ask for the GitHub connector to be added during setup. It lets Claude read the design-tokens package so that the skill stays in sync with what ships. The GitHub connector is optional: a team can build the skill without it, using the Figma and Notion connectors and a working folder of brand files.